Two uses of the extra request options in the Anthropic PHP SDK should be avoided. The first is supplying the same query parameter twice, once as a documented argument and again in `extraQueryParams` under `RequestOptions::with()`; choose one location for it. The second is hand-writing an `anthropic-beta` header through `extraHeaders` to send betas to the Claude API. For that job, call a beta method and fill in its `betas` parameter.